The Claude Java SDK and the Claude PHP SDK both derive structured outputs JSON schemas from classes, but they handle required fields differently. Java marks all properties of a class-derived schema as required and disregards the `false` in Jackson's `@JsonProperty(required = false)`. PHP makes a property optional when its type is nullable (`?type`) and required otherwise.

```java
@JsonProperty(required = false)
public String nickname; // still required
```

```php
public ?string $nickname; // optional
```